`sessions.events.send(session.id, { events: [event] }, { signal })` posts an event to a Claude Managed Agents (beta) session in the TypeScript reference custom tool loop. The loop sorts `Anthropic.APIError` failures by status. A 401 or 403 is thrown. A 5xx, 408, 409, 429 or missing status (counted as 500) is retried after 10 seconds. Any other status below 500 drops the event, because retrying can't change the answer, as with an archived session.

```typescript
while (true) {
  try {
    await sessions.events.send(session.id, { events: [event] }, { signal });
    return;
  } catch (error) {
    if (signal.aborted || !(error instanceof Anthropic.APIError)) throw error;
    const status = error.status ?? 500;
    if (status === 401 || status === 403) throw error;
    if (status < 500 && ![408, 409, 429].includes(status)) return;
    await sleep(10_000, undefined, { signal });
  }
}
```